Under the currency and locale rule of Anthropic's Small Business plugin, every amount a skill emits begins with an ISO currency code, as in `GBP 1,240`, `AUD 18,400` or `USD 0.50`. A bare `$`, `£` or `€` is never allowed, because a bare symbol is ambiguous across four dollar currencies and renders wrong in a mono column. Abbreviated figures keep the code, for example `GBP 43k` and `AUD 1.2m`. Spreadsheets follow suit, and negative values still appear in red:

```
"GBP "#,##0.00
```

That number format replaces `$#,##0.00`.